DockQ is a score for pose agreement between two models of the same protein complex. It was published by Basu & Wallner (PLoS One 2016), and a DockQ v2 also exists. Its values map to CAPRI quality classes: ≥ 0.80 is high, ≥ 0.49 is medium and ≥ 0.23 is acceptable. The binder-gauntlet thresholds reference in anthropics/life-sciences lists these classes among its conventions for complex re-prediction.